`earlier_results` is part of the JSON output of Claude Code, Anthropic's agentic coding tool, added in version 2.1.353. It appears in the output of this command:

```bash
claude -p --output-format json
```

When background work starts another turn, `earlier_results` holds the answers that were given in the earlier turns. The same release also made skills from MCP servers generally available.